Finding a server tool call without a result at the end of a Claude API response does not tell you how to continue, because two situations produce it. Look at whether one of your own tools is owed an answer. If so, run it, return the response, and add a user message of `tool_result` blocks; the stop reason in this case is `tool_use`. If nothing is owed, pass the assistant content back unchanged, or use the resumption token when the beta Resumable Messages feature is enabled; this case is `pause_turn`.